"Save" is the last step of List Mode in the Common Room plugin's prospect skill, and it covers only the rows that the seller approved. Claude is directed to follow the skill's Step 5, "Save the List", which dedupes, checks fit, saves, segments and reports. Each record is created from its own email, LinkedIn URL or domain, or from its Prospector ID when the earlier Prospector lookup found one.